A volunteer coordinator at an animal shelter, Beatriz, suspects that last night's adoption form never reached her spreadsheet. She asks her more technical brother which of Claude's tools deal with what starts an automation and with what happened when it ran.

He points her to two groups among the tools of the Zapier connector for Claude. Four names concern triggers, the events that start an automation:

```
search_triggers
get_trigger_fields
get_trigger_field_choices
get_trigger_run
```

Three names concern runs:

```
list_workflow_runs
check_workflow_run
get_run_output
```

Beatriz does not need to memorize them to get help. The Zapier listing says users can list and check their automations from chat, so she can ask Claude in plain words to check the adoption-form automation.